**The file's type decides the block, not the Files API**

Uploading looks the same for a contract, a photo or a table of sensor readings, but referencing those files in a Claude Messages API request does not. A contract saved as a PDF (`application/pdf`), or notes saved as plain text (`text/plain`), go in a `document` block, where Claude can analyze and process the text. The photo belongs in an `image` block. The sensor readings, like other datasets and files with no single fixed MIME type, are attached with a `container_upload` block so that the code execution tool can work on them.